**`PermissionRequest` hooks and exit code 2**

`PermissionRequest` is a Claude Code hook event on which exit code 2 can't block. Many events, such as `PreToolUse`, treat exit 2 as a signal to stop the action, but Claude Code doesn't read it as a decision here. A `PermissionRequest` hook that needs to deny the request has to do so through the `decision` object in its JSON output.